A .NET developer on Windows copies a file location from Explorer, backslashes and all, and pastes it after an `@` sign in his assistant's instruction file. The API conventions in that document never seem to take effect.

The `@` line is an import in Claude Code's CLAUDE.md, the file of persistent instructions read at the start of each session. An import loads the referenced file into context together with the CLAUDE.md. On Windows, import paths have to be written with forward slashes. When folders are separated with backslashes, Claude Code doesn't load the file. He corrects the line to:

```text
@C:/Users/me/docs/api-conventions.md
```

The drive letter and folder names stay the same, and only the direction of the slashes changes.